**My understanding is that the credential skill in API Connections - Automations.app writes a plan, and that the plan goes beyond key rotation. Correct?**

Correct on both points. The Claude marketplace listing for the API Connections - Automations.app plugin describes `api-credential-lifecycle` as a skill that drafts a secure API credential lifecycle plan. Rotation, the replacement of an old credential with a new one, is one of five topics. The plan also addresses encrypted storage, expiration, disconnect and revocation verification, the last of which is a check that a revoked credential really has been revoked.